**I'm new to the Compliance API and saw "unreadable" on a Purview label check. What went wrong?**

The cause lies in the file. When `GET /v1/compliance/activities` returns a `claude_file_text_extracted` activity whose `purview_sensitivity_labels` has `type` `"unreadable"`, no Microsoft Purview sensitivity label could be read because of the file itself. Two typical reasons are a damaged file and an older Office format such as .doc. The value says that the read failed, and it makes no claim about whether the file carries a label. The original file is not kept, so this record doesn't name it; a file that was also uploaded has its own separate upload record.